**Q: I changed `MCP_INSPECTOR_SECRET_KEY` in my shell, but the running mcpdo daemon seems to have the old value. Also, do my stdio servers see that key?**

That behavior is expected in MCP Inspector v2. The daemon `mcpdod` inherits the environment of the `mcpdo` command that spawned it, including `MCP_INSPECTOR_SECRET_KEY` if it was set there and its own token in `MCP_INSPECTOR_DAEMON_TOKEN`. It keeps those values for its whole lifetime, whatever you change later.

Stdio servers that it starts receive only a short allowlist (`HOME`, `LOGNAME`, `PATH`, `SHELL`, `TERM`, `USER` on macOS and Linux) plus their configured `env:`, snapshotted from the shell that ran `mcpdo connect`. The key is not handed to them directly, but the allowlist is hygiene and not isolation, since those servers run as your user.